**Is an accepted spec document all the MCP Filesystems Working Group needs, or does someone have to build the thing?**

Working code is required too. The success criteria of the Model Context Protocol (MCP) Filesystems Working Group set two implementation targets. The first is reference implementations in at least two Tier 1 SDKs. The second is two independent server implementations that exercise the adopted filesystem operations against a common client. One server would not meet that second target, and neither would two servers each tried only with a different client. These targets stand alongside the criteria for accepted Extensions Track SEPs (specification proposals) and for resolving related proposals.